`status` and `usage` can be read straight from a retrieved Claude Managed Agents (beta) session. Awaiting `client.beta.sessions.retrieve` with a session ID in the TypeScript SDK yields the session object, and both values are properties of it, so a single request covers the two. One value that `status` can hold is `"terminated"`.

```typescript
const session = await client.beta.sessions.retrieve("sesn_011CZxAbc123Def456");
console.log(session.status, session.usage);
```